**Q: I love Ruby pattern matching, so I wrote `case … in` to pick tool-use blocks out of a response in a typed example for the Anthropic Ruby SDK. Sorbet hates it. What should I write instead?**

Sorbet never narrows types through `case … in`, and under the `typed: strong` sigil it rejects the construct outright as an untyped branch. For Sorbet-checked code, the anthropic-sdk-ruby CLAUDE.md lists forms that do narrow: a classic `case … when Klass`, a `grep` by class, or an `is_a?` check. To collect tool-use blocks from a content list, `grep` is short:

```ruby
content.grep(Anthropic::Models::ToolUseBlock)
```

When you are handling a single value, branch with `when Anthropic::Models::ToolUseBlock` or test it with `is_a?`.